Feed a hillclimb analyzer only the cases a Claude API prompt failed worst, and the fixes it suggests in each improvement round will address the pathological tail of the eval while the broader population goes unseen. A second effect compounds the first. Scores for that hand-picked train slice tend to rise on a re-run even with nothing changed, since the cases were chosen for scoring low at baseline. That chance-driven rise is regression to the mean.